**Decision guide: integrating an external service with @Claude**

An admin who wants @Claude, the agent that responds to `@Claude` tags in a connected chat surface, to work with an outside service can use the questions below. The answers come from the `config-guide` skill of the claude-tag-troubleshoot plugin (GitHub repository anthropics/claude-tag-plugins).

**Does a preset exist for the service?**
If so, use it. The guide states the rule directly: "Use a preset whenever one exists for the service you're integrating."

**What does choosing the preset save?**
It saves writing each piece of the integration by hand. A preset is an integration template that is applied with one click in the admin UI. Selecting it creates the credential and the network rule that a common integration needs, and it also creates MCP server entries where those apply.

**What is a connection, and which kinds are described?**
The guide uses the word connection for an authenticated link to an external service. It covers OAuth-based connections, such as Google Workspace, and MCP connections.

**Is the goal to make an MCP server's tools available in sessions?**
That is what an MCP connection does. It attaches an MCP server to sessions, and from then on the server's tools are available.

**Which sessions get those tools?**
The answer depends on the identity profile, the configuration element selected to carry the integration. The tools of an attached MCP server are available in any session where that profile applies, so the admin should decide which profile carries the integration before adding it.